A warehouse robotics vendor has a support assistant on the Claude API that posts each answer to an outside help-desk service. The developer, writing up how data flows through the assistant, is about to state that nothing is stored anywhere.

That statement goes too far. The vendor has legacy zero data retention (Legacy ZDR), under which Anthropic does not store prompts or responses at rest after the API response is returned, except where needed to comply with law or combat misuse. Data processed by third-party websites, tools, or other integrations is not covered. Some of those services may have similar offerings, so the developer needs to review the help-desk provider's data handling practices separately, and repeat that review for each added service. The write-up should also record a limit on Anthropic's side: flagged content and legal holds fall outside Legacy ZDR coverage.